An eval set is a collection of test cases used to measure how well a Claude-based system performs. Guidance from July 2024 favored volume when building one: a larger number of test cases with automated grading is better than a smaller number of test cases with high-quality human grading.